Below the settings in his plugin's file, a technical writer named Owen has several paragraphs of project notes, and he wants a script to grab that text alone. In a Claude Code plugin's `.claude/plugin-name.local.md` file, this text is the markdown body, everything after the `---` line that closes the YAML frontmatter. The parsing reference in the plugin-settings skill of Anthropic's plugin-dev toolkit extracts it with `awk`:

```bash
FILE=".claude/my-plugin.local.md"
BODY=$(awk '/^---$/{i++; next} i>=2' "$FILE")
```

The pattern `/^---$/` matches marker lines, and `{i++; next}` increments a counter and skips each such line. The condition `i>=2` prints the lines that come after the second marker. Owen's notes happen to use `---` between topics. The reference says the extraction still works when `---` appears in the markdown body, because only the first two markers at the start are counted.